Leila's analytics team all need Claude Code to reach the same database tool, and each new hire currently copies the setup from a chat message. Leila also uses a browser tool of her own that nobody else wants.

Both tools connect through Model Context Protocol (MCP) servers, which give Claude access to external tools, and Claude Code stores the two kinds in different files. The shared database server goes in `.mcp.json` at the repository root. That file is project-only and meant to be committed, so teammates receive it with the code. In interactive sessions, the servers that a person has approved load when the session begins.

Leila's browser server goes in `~/.claude.json`, which is global-only and not committed. That is where Claude Code keeps personal MCP servers.